A home-brewing companion tries to make Claude think harder when a user asks for water chemistry adjustments. The developer added the setting mid-chat, but can't tell whether it applied to that answer, the next one, or every answer afterward.

This is per-message effort in the Claude API, which changes effort (the cost-versus-quality setting) through a system message sent with a beta header. Its behavior follows rules about placement and timing, and the brewing app's confusion maps onto them: where the system message must go, when a change takes effect, and how long it holds.

Those rules are at `https://platform.claude.com/docs/en/build-with-claude/effort-per-message.md`. The same page lists the feature's errors and restrictions and names the platforms and models that support it. The developer should check the app's platform and model against that list first, then compare the message's position with the placement rule.